**Is Claude on the GSA Schedule? I believe it is, through a reseller.**

It is. Government entities can get Claude on the GSA Multiple Award Schedule through Carahsoft, which resells and distributes Claude for Anthropic. Carahsoft also makes Claude available on cooperative contracts such as NASPO ValuePoint and OMNIA Partners. Those two are given as examples, and Anthropic points buyers to Carahsoft's current contracts for what is on offer. The Carahsoft channel is limited to government, since commercial entities are not able to procure through it. An agency is not required to use Carahsoft, because buying directly from Anthropic is also an option for government entities.